Priyanka, a junior analyst at a long-only fund, has an hour before her portfolio manager asks whether a stock is worth a closer look. She needs a dense summary that helps test the case for owning it.

The S&P Global partner-built plugin in the GitHub repository anthropics/financial-services has a tear-sheet skill, and its `equity-research.md` reference file defines an Equity Research Tear Sheet for this job. It is a dense snapshot for buy-side or sell-side analysts evaluating an investment, with emphasis on valuation, forward estimates, financial trajectory and analyst consensus. Its organizing rule is that "Everything supports or challenges an investment thesis."

The skill produces a Word document from S&P Capital IQ data and requires an S&P Global LLM-ready API subscription. The plugin's README warns that outputs are not guaranteed to be correct, so Priyanka should verify the figures before the meeting.